A developer at a document-review startup sees very large conversations fail, and his monitoring files them under picture problems. He spends a morning inspecting attachments before suspecting that the whole conversation is simply too big to send.

The Claude Agent SDK for TypeScript relabeled this failure. Version 0.3.229 changed conversations whose messages alone exceed the API's 32 MB limit to end the turn with `terminal_reason` `"api_error"` instead of `"image_error"`. The `StopFailure` `error_details` value reads `"request_body_over_limit: …"`.

On 0.3.229 or later, he should stop watching `"image_error"` for this case. He can check for `terminal_reason` equal to `"api_error"` and then test whether `error_details` begins with `request_body_over_limit:`, which identifies a conversation over the 32 MB limit.